The build-list component of the RocketReach plugin for Claude Code and Cowork assembles a list of people or companies from filters. A user can filter on title, seniority, department, industry, company size, location and more. According to the Claude marketplace listing, build-list returns a structured table that the user can export.